**Q: Why does Claude for Manufacturing bundle a quality write-up and a purchasing request into one chain?**

Because the handoff between those two areas is the thing being fixed. The supplier-escape-to-alternate-source skill describes itself as the "cross-area proof point" of Anthropic's Claude for Manufacturing plugin. By the skill's own account, a quality finding automatically starting a sourcing action essentially never happens today, and the reason it gives is that quality and purchasing live in different systems and different departments. The skill says that handoff is the whole point of the chain. So the two quality steps, `ncr-writeup` and `root-cause-capa`, lead into `supplier-quote-request`, which builds the request for quote (RFQ) to an alternate supplier once a named person owns the finding that the supplier caused the defect.